**Making sure a "deny" holds for custom tools in Claude Managed Agents**

A denial is supposed to keep a custom tool such as `run_tests` from executing. When the Python SDK does the executing, that depends on which release is installed, because an older runner can execute a call despite its denial. Running the latest version of the `anthropic` package is the precaution, and it applies to any program built on the session tool runner, created with `AsyncAnthropic().beta.sessions.events.tool_runner(...)`.